An unavoidable edit, in a Claude Opus 5.6 migration, is a change that a running conversation already contains or needs, such as a changed tool definition. It matters if it would fail the prefix check, which requires content before a returned thinking block to be unchanged. Two options exist. The conversation can finish on the current model without the migration changes, or the API can be told to drop the failing thinking blocks.